**Q: I get that an always-on agent wakes up, does some work and goes back to sleep. But what makes it wake up again? Does one run somehow lead to the next?**

It can, in two ways. William Hu's Claude Platform guide "Building always-on agents" (November 13, 2026) describes five primitives that form a cycle: an event inbox, timers, memory, permissions and an outbox. A run, meaning one period of work, can set a timer that wakes the agent again later. A run can also send the user a message through the outbox, and when the user replies, the answer comes back as an event in the inbox. The inbox is the durable list of events from which a worker starts runs, so the reply begins another run.